**Leftover `output-300k-2026-03-24` header in our PHP batch job: keep it or drop it?**

*We're moving nightly batch requests from Claude Sonnet 5.5 to Claude Sonnet 5.6. I assume the header still buys us the bigger output cap.*

It buys you nothing on the new model. The `output-300k-2026-03-24` beta header raises the output limit for batch requests on Claude Sonnet 5.5, but it has no effect on Claude Sonnet 5.6, where extended batch output isn't available.

The value to review is `maxTokens`, the PHP and Java name for `max_tokens` (C# and Go call it `MaxTokens`). If a Claude Sonnet 5.6 batch request sets it above the standard limit, the request returns an error, header or no header. Bring each batch request's output within the standard limit before you change the model.